Kenji, a student building portfolio projects, has never written a design brief. He is unsure how to phrase a request for a web interface and assumes he needs special syntax.

With Anthropic's Frontend Design plugin (`frontend-design`), the request is an ordinary sentence describing the interface. The plugin's README in the `claude-plugins-official` repository shows three example prompts:

```
"Create a dashboard for a music streaming app"
"Build a landing page for an AI security startup"
"Design a settings panel with dark mode"
```

Each opens with a verb, names a kind of interface (a dashboard, a landing page, a settings panel) and adds a little context, such as the product it serves or a feature it needs. Kenji can copy that shape for his own projects. No command appears in the examples, and the README says Claude uses the plugin's skill automatically for frontend work.